**HIPAA readiness and organization-level webhooks**

An organization that has HIPAA readiness enabled cannot use the Claude API's webhook endpoints that are owned by the organization instead of a workspace. That feature, organization webhook endpoints, is still in beta. The restriction covers Update Organization Webhook Endpoint (`POST /v1/organizations/webhooks/{webhook_endpoint_id}`). Organizations without HIPAA readiness still depend on Anthropic switching the feature on for them and must include the header `anthropic-beta: webhooks-2026-10-07` in every call.